**Q: Can I change Allowed websites on our Claude Tag gateway connection to `*.example.com` so it covers our other subdomains?**

No. For a gateway connected through Claude Tag's federated agent access, the Allowed websites value is exactly the gateway's host. It can't be widened or given a wildcard. That host is the only one to which Claude sends the identity token, so for a gateway registered as `gateway.example.com`, the token goes to `gateway.example.com` and to no other subdomain. If you are considering registering more gateway addresses instead, an organization has 5 registered addresses, counting gateways and authorization-server audience addresses together.